A bundle in Claude Tag is a named set of connectors, repositories, domains, plugins, and instructions that an admin adds to more than one place. Claude Tag is Claude working in a team's Slack channels, available on Team and Enterprise plans. Bundles have their own tab, **Bundles**, which is one of the five tabs under **Claude's access** on the admin page at `claude.ai/admin-settings/claude-tag`.